Batch processing in the Claude API stream makes Claude's thinking text arrive unevenly, with big pieces sometimes landing between small ones. A client rendering this text should tolerate varied chunk sizes in `thinking_delta` events. It should also avoid marking a thinking block as having no text after seeing one blank event, since an empty `thinking_delta` can occur in a block that does contain text.